`VerbNoun` is the AWS naming convention that IAM actions for Claude Platform on AWS follow: a verb comes first and the object follows, as in `GetModel`, `ListFiles` or `CreateAgent`. The verbs are assigned with discipline, so the `Get*` and `List*` wildcards mark out a clean read-only boundary among the actions in the `aws-external-anthropic` namespace.